**Before I promise my team that the MCP tunnel pods' egress can be limited with one Helm value: is there a prerequisite?**

There's one, and it's on the cluster side. The Claude Enterprise MCP tunnel chart limits outbound traffic from the tunnel pods when you enable its egress policy in `values.yaml`:

```yaml
networkPolicy:
  egress:
    enabled: true
```

The policy takes effect only if your cluster's network plugin enforces NetworkPolicy. On a cluster whose plugin doesn't enforce it, the value restricts nothing, so check that first.

Plan the `networkPolicy.egress.mcpServers` list too. Left empty, it allows all pods in the release's namespace. Once it has an entry, you need to list each MCP server that you route to.